If a Claude Code plugin needs a value from the user, such as an API token, Claude Code can ask for it at the moment the plugin is enabled; define it in the `userConfig` object of the manifest, `plugin.json`. If the plugin can't work unless another plugin is enabled, name that plugin in `dependencies`, an array that takes strings or objects. Message channels the plugin offers, each tied to one of the plugin's own MCP servers, are listed as objects in the `channels` array.